A chess-training site offers two Claude API features: a brief review of one game, and an agent that works through a player's entire tournament archive over a long session. The owner has heard that condensing conversations cuts costs and wants it everywhere. The feature in question is compaction, a server-side edit that summarizes the conversation and continues from the summary. What it saves depends on session length. In the runs measured for the Claude Platform docs, compaction took roughly a third off the bill of the long run and saved nothing on the short run. That makes the archive agent the place to try it, while the single-game review has little reason to use it. Those figures are directional rather than guaranteed, so the owner should confirm the effect on the site's own workload.